# Worked example: a tracing setup and a chart in Claude Code 2.1.314

Priya uses Claude Code 2.1.314 (October 30, 2026) for two jobs in one afternoon, and two skills that the release updated shape the results.

**Tracing.** She runs `/claude-api` and asks for API tracing to Datadog. The release updated this skill so that its Datadog setup sends the same header that the Console sends:

```
dd-llmobs-enabled: true
```

She also asks how to install `ant` on her Mac. The skill's install instructions dropped the macOS `xattr` step in this version because it was outdated, so the step she remembers is absent.

**The chart.** Next she pastes a long table of request counts, which collapses into a `[Pasted text]` pill, and asks for a pie chart. The bundled dataviz skill was updated to answer donut and pie chart requests with ranked bars, or with a segmented bar that prints its values. The skill's advice on tick labels changed as well. Y-axis labels are printed in full under 10,000, and horizontal ones in full under a million where they fit. A y-axis tick at 8,500 is under its threshold, and a horizontal tick at 250,000 is written out if there is room.

**Finding the prompt again.** Later she wants to reuse that request but remembers only a row label from the table. Ctrl+R searches prompt history, and 2.1.314 improved it to match text inside collapsed `[Pasted text]` pills, so typing the label finds the prompt.